# Troubleshooting: Claude Desktop SSH sessions that can't use the host's Amazon Bedrock profile

This entry covers SSH remote sessions in which the Claude Code engine signs in to Amazon Bedrock with an AWS profile on the SSH host (Claude Desktop 7.37095.0 or later, Linux or macOS host).

**The session is refused with `Couldn't start Claude Code on <host>`.** Look at the path of the AWS files' folder on the host. Each folder name in it, the home directory's included, may contain only letters, digits, and `. _ @ + = : ~ -`. One other character, such as a space, causes this refusal.

**SSH sessions are refused and no profile name is configured.** When `inferenceBedrockProfile` is unset and the folder is `~/.aws`, sessions are refused unless a launcher, a program the host names for this purpose, starts Claude Code. Set the key to the profile's name, then set up that profile on each host for each connecting user.

**Security software guards `~/.aws`.** Claude Code runs as the user and has to read the AWS files. Agree with the security team on an exception or on a different folder.

**The profile works in a terminal but the engine doesn't sign in.** Check whether the host reaches AWS only through a proxy. On such a host, a profile that assumes a role fails to sign in, whatever the terminal shows. Also confirm that the host can reach the AWS hosts the profile signs in through.

**Turns worked earlier and now fail.** The user's AWS sign-in on the host may have expired. Claude Desktop can't sign in there or renew the sign-in, so the user must sign in again from a terminal on the host. For single sign-on, the host needs AWS CLI version 2.